**The `disabled` thinking type**

`disabled` is the `type` value that switches off thinking, Claude's reasoning before an answer, in a Messages API request:

```json
"thinking": {"type": "disabled"}
```

The Messages API has thinking on by default, which is why an explicit off switch exists. It comes with a condition: the value turns thinking off only on models that accept it. The same parameter covers the reverse case too. Where thinking is off by default, setting `thinking` is how a developer turns it on.